On Monday morning, a commercial coordinator at a software reseller wants to know which Chilean government opportunities close soon, and which ones are sitting in the folder her team set up for the health sector.

The Masnet plugin for Claude handles this with `masnet-licitaciones`. Licitaciones are tenders, and this skill searches, reviews and evaluates those published on Mercado Público, working in Masnet. Its description says to use it when a person asks about tenders or opportunities, and it gives examples that match her morning: tenders closing soon, and those in a folder or under a tag. She can ask for the ones closing soon, then for the contents of the health folder, and then for an evaluation of a particular tender.